**Who decides when a session transcript goes away?**

The developer does, because a transcript is kept until it is deleted by them. That holds when the agent has worked on a mounted GitHub repository, too. The reason is that Claude Managed Agents (beta) treats sessions as stateful resources. The endpoints covered by this data handling are `/v1/environments`, `/v1/sessions` and `/v1/agents`.